**My command-line tool is set up as a public client. I'd prefer not to put all the Claude sign-in parameters in the query string. Do I have any alternative?**

Yes: use a pushed authorization request (PAR). Signing in with Claude (beta) offers two request styles. A standard request carries the authorization parameters in the query string, while a pushed request carries them in a request body and hands back a `request_uri` for the authorization URL. Public clients may use either style.

As a public client, your tool sends no client assertion. Out of the client authentication parameters, it sends `client_id` and nothing more.